**Limits on one `ui.render` tree**

A `ui.render` hook in a Claude Code mod returns a tree of elements, and one tree has four limits that decide whether it's drawn:

- 32 nesting levels below the root element
- 20,000 elements and text children
- 262,144 `Raster` cells, each `Raster`'s `columns` times its `rows`
- 2 MiB of PNG or RGBA bytes across all `Image`s

A tree over any of them isn't drawn. For the rows stacked above the prompt, elements, `Raster` cells, and `Image` bytes add up across the rows against these same limits.